**My desktop is high resolution. Will the SDK shrink screenshots for Claude automatically?**

It won't. The computer toolset, in beta in the Python and TypeScript SDKs, performs no resizing on its images. If an image exceeds the limits of the model you're calling, the Claude API rejects it.

Sizing therefore falls to your driver, the code you supply that operates the desktop. Two tools produce images: `screenshot` and `zoom` each return a `BetaScreenshotResult`, which Claude reads as one image block. Have the driver bring those images within the model's limits before returning them, and account for coordinate scaling when you do.